Support agents at an electronics manufacturer sometimes hit their Claude Enterprise cap in the middle of a product recall, and IT hears about it afterward. A developer can find them beforehand by combining two APIs.

First, the cost endpoint of the Usage and Cost Analytics API supplies month-to-date spend per member. Next, the Spend Limits API's `GET /v1/organizations/spend_limits/effective` supplies the caps, fetched in batches for just the top spenders or for everyone above a dollar threshold. The job flags agents whose `period_to_date_spend / amount` reaches its threshold.

Three responses are open for a flagged agent: raise the cap with `POST /v1/organizations/spend_limits`, approve their pending increase request if one exists, or contact them. The Spend Limits API is limited to Claude Enterprise organizations. One Admin API key with `read:analytics`, `read:spend_limits` and `write:spend_limits` covers the whole job.